For a multi-turn application that needs past reasoning to remain in context by default, the model version matters. In the Sonnet family, Claude Sonnet 4.6, 5, 5.5 and 5.6 keep thinking blocks from all earlier turns. Among Opus models, Claude Opus 4.5, 4.6, 4.7, 4.8, 5, 5.5 and 5.6 do. So do Claude Haiku 5.5, Claude Fable 5, 5.1 and 5.2, and Claude Mythos Preview, 5, 5.1 and 5.2. The application sends the blocks back to the Claude API, and these models retain them.